**`docker compose exec -T postgres` for the signing key**

`docker compose exec -T postgres` carries the SQL that deletes the worker token signing key of self-hosted Claude Managed Agents on Docker Compose. Stop the server first. Work from the old Compose directory during an upgrade, right after the database backup, or from the running stack's directory if you've already upgraded. On 0.15.0 or earlier, the service to stop is named `cma-onprem`.

```bash
docker compose stop cma-server
echo "DELETE FROM store_config WHERE key = 'worker_token_key';" \
  | docker compose exec -T postgres sh -c 'psql -U "$POSTGRES_USER" -d "$POSTGRES_DB"'
```